A person who took part in Anthropic Interviewer or another Anthropic study or survey can submit a rights request by email. To learn what those rights are, how long Anthropic keeps personal data, how international transfers work, or how to reach the Data Protection Officer, the place to look is the corresponding part of the main Anthropic Privacy Policy. Those topics are handed off to it by the Supplemental Anthropic Interviewer Privacy Policy.